**During a rolling deploy we cancel workers that still have live sessions. What cleanup do they perform on the way out, and what do they skip?**

A canceled Claude Managed Agents (beta) self-hosted worker shuts the running session down before it exits, as it does when you stop a session. With memory stores attached, it also uploads new and changed files and then removes the store directories.

Deletions are the part it skips. The teardown sends none, so a memory that the agent deleted is still in the store afterward unless an earlier sync had already deleted it there. All of this applies to cancellation only, since a killed process runs no teardown.